Independent technicians facing complex repairs are the intended users of the second-place project in the Built with Opus 4.7 hackathon. It came from someone who knew the trade: Alexis Chapellier of Reignier-Ésery, France, repaired electronics for years and then created RepairMind, a management platform for repair shops that is powered by AI. His hackathon tool for those technicians is called Wrench Board.